**`ConsoleSpanExporter` with the Anthropic Ruby SDK**

`OpenTelemetry::SDK::Trace::Export::ConsoleSpanExporter` writes spans to the console. Wrapped in a `SimpleSpanProcessor` and passed to `config.add_span_processor` inside an `OpenTelemetry::SDK.configure` block, it gives you a registered tracer provider that prints each span the Anthropic Ruby SDK produces for Claude API calls. A span is OpenTelemetry's record of one operation. The client is created after the block, with a plain `Anthropic::Client.new`.

```ruby
require "anthropic"
require "opentelemetry/sdk"

OpenTelemetry::SDK.configure do |config|
  config.add_span_processor(
    OpenTelemetry::SDK::Trace::Export::SimpleSpanProcessor.new(
      OpenTelemetry::SDK::Trace::Export::ConsoleSpanExporter.new
    )
  )
end

client = Anthropic::Client.new
```